**Timeline: where data sits during a Binder Gauntlet run**

This timeline follows the guide for Binder Gauntlet, the miniprotein binder design skill in Anthropic's anthropics/life-sciences repository, which runs under a program grant.

**During GPU steps.** The design and prediction tools run on the user's machine or cluster. They make no network calls once their weights are in place, and jobs on a cluster need no egress. The session creates cluster objects only in the namespace the user names and labels each one, so that it can remove only those objects.

**During the conversation.** The model receives, under the organisation's program terms, the prompts, any job output Claude reads, and the files Claude opens or writes: target files, `TOOLS.md`, job scripts, result tables, the report and the dossier. Processing happens on Anthropic's first-party service.

**As results arrive.** Every output file goes to the working folder or work volume. Nothing is written back to the repository.

**Before a design is ordered, expressed or shown outside the team.** Five hand checks come first. People open several models beside the target to confirm a plausible interface on the claimed site, and they search each sequence against public databases and their own collections for close matches to known proteins and existing binders of the target. They read the developability table against the expression system's rules and the "not checked" section against their diligence list. They also confirm that the verdict of the held-out predictor, kept out of the session, was applied.

**For 30 days.** Anthropic retains program usage for this period on every program surface. Zero data retention is unavailable, and existing zero-retention or custom-retention agreements do not apply to usage under a grant. Anthropic never uses program usage for model training or product improvement.